**`*` and `**` in Claude Code `Read` and `Edit` patterns**

In the gitignore patterns that Claude Code's `Read` and `Edit` permission rules use, `*` matches within a single path segment and can appear at any position in the pattern. `**` matches across directories. A pattern that matches a directory also matches the files under it, so the rule below covers both `src/deep/` and `src/deep/a.ts`, even though it has only one `*`.

```json
{
  "permissions": {
    "allow": [
      "Edit(src/*)"
    ]
  }
}
```